Memory, skills, and connectors (links to apps such as Gmail or Slack) that you configured in Claude are ready the first time you message Claude Duet. The reason is that this research preview is built on your Claude account. Your account settings apply to it as well, and so do the usage limits of your Pro, Max, or Ultra plan. Anthropic offers it by invitation to accounts in Brazil, India, Indonesia, Japan, and the US.